# A Session's Life Cycle Under Claude Code 2.1.314

Several changes in Claude Code version 2.1.314 line up with stages in the life of a session. Each applies to particular surfaces, named below.

**At startup.** Cloud sessions launched from the web, desktop and mobile apps now start even when a setup script exits with an error. Previously that error caused the session to fail to start.

**When a scheduled run begins.** Scheduled tasks that run in Anthropic's cloud now load the plugins enabled on the user's claude.ai account.

**When an MCP tool is called.** In Cowork cloud sessions under auto mode, a hook may try to allow the call. That allow now counts as no answer, so either the classifier or a permission prompt decides whether the call proceeds.

**When auto mode blocks a call.** The message has become more specific. It gives the name of the command, explains that Claude may retry and that auto mode checks again, and directs the user to `/permissions` to review what happened.

**When the user walks away.** VS Code and the Code tab of Claude Desktop gained idle compaction. A conversation that has reached 200K+ tokens and sits idle is summarized.

**When the user comes back.** The summary is put to use on the next message under one condition: the prompt cache has expired.